An amateur-astronomy Q&A bot carries a homemade size estimator. Before each call it guesses how large the history is, and past a limit it deletes the oldest messages. The maintainer would rather state a limit once and let the service handle the rest.

Compaction at a token threshold, a beta feature of the Claude API with its own beta header, works that way. The developer sets a trigger through one parameter on ordinary requests. When input tokens reach that trigger, the API decides to compact, and Claude summarizes the older turns into a compaction block.

The history code stays simple. The bot appends the response as usual, and the API drops whatever came before the block. Compaction runs inside the request that reaches the threshold, so it cannot happen in the background. Anthropic recommends compaction on demand wherever that is available; the threshold kind suits API-managed context.